Sofia teaches a programming course and gives students a grading agent to run on their projects. She wants each run to have a dollar ceiling, including whatever helper agents it launches, and she has been watching costs manually.

The Claude Agent SDK has a spend limit that is set as a query option: `max_budget_usd` in Python, `maxBudgetUsd` in TypeScript. There is no limit by default, so Sofia must set it. The cap counts the call's own spend, and requests made by subagents (the separate agent instances Claude spawns) are included.

```python
options=ClaudeAgentOptions(
    allowed_tools=["Read", "Grep", "Glob", "Agent"],
    max_budget_usd=5.0,
)
```

The TypeScript form is `maxBudgetUsd: 5`. This description holds for Python SDK v0.2.127 and TypeScript SDK v0.3.219 and later. On earlier releases, some limits are missing or default differently, so she upgrades before relying on the cap.